**Got a 400 `thread_continue_in_flight` after a retry. What now?**

Another request is still continuing that message thread. Message Threads (beta, header `message-threads-2026-08-12`) lets the Claude Messages API hold a conversation so that a continue request sends only new messages, and each response `id` can be continued just once.

Either wait for the other request to finish and use its response `id` as your `previous_message_id`, or replay by sending the whole conversation in a new request with `"thread": {"type": "create"}`. Waiting suits the case where your code can still get the other request's result. If your retry followed a continue stream that dropped before `message_stop`, go with the replay.